**Q: My Claude Skills call came back, but the Cookbook notebook prints "No files found in response". Where do I look?**

The October 2025 Python notebook "Introduction to Claude Skills" (Skills in beta) lists four checks:

1. Confirm that the request includes the code execution tool, `{"type": "code_execution_20250825", "name": "code_execution"}`.
2. Inspect the response content to verify that the skill was loaded.
3. Make sure the task actually requires creating a file.
4. Read the response text for error messages.

For the second and fourth checks, print the content blocks of `response`, the object returned by `client.beta.messages.create()`:

```python
for i, content in enumerate(response.content):
    print(f"{i}. {content.type}")
    if content.type == "text":
        print(content.text)
```